A remote MCP server reachable only over `http://` can't be added as a claude.ai connector from the Claude Code terminal; it goes into your Claude Code configuration through `--transport http`. For a connector, the URL must start with `https://` and carry an ASCII host name, while the name you pick must run from 1 to 128 characters. When the host name isn't ASCII, Claude Code prints `--web needs the host name in ASCII` along with the host name to put in the address. These limits belong to `claude mcp add --web`, which stops when one is broken.